Hye-jin is a doctoral student in economics studying how crypto markets relate to one another. She is comfortable asking research questions in plain English and wonders whether a data tool for Claude was made with people like her in mind or only for trading desks.

The Claude marketplace listing for the CoinDesk Data & Indices Connector answers this directly. It says the connector is "Built for traders, analysts, and researchers who need comprehensive, cross-market digital asset intelligence through natural language." Researchers are one of the three audiences named, alongside traders and analysts.

Two phrases matter for her. "Cross-market" matches her interest in several markets at once, and the listing covers spot prices, indices, futures and options. "Through natural language" matches her wish to ask in ordinary sentences. She finds it in the marketplace as "CoinDesk" and selects Add to Claude.